**Once BoardWise is added to Claude, what can Claude actually do with it? I'm wondering whether it helps with timing or with writing back to a licensing board.**

It covers both, according to the BoardWise listing on the Claude marketplace. BoardWise is a read-only educational MCP server for licensed professionals with state licensing-board matters, and Claude can use it in four ways. For timing, Claude can look up response deadlines that are specific to a jurisdiction. For writing back, it can generate a structured outline for a response letter. It can also search BoardWise's library of educational guides and surface curated resources. One condition applies to all four uses: every response is general educational information, not legal advice.